**Before I flip on the IP allowlist for our Claude Platform org: will file uploads and token counting be restricted as well, or only chat completions?**

They will be restricted too. In a Claude Platform organization, the allowlist (in beta) applies to these endpoints, whether the caller uses an API key or a Workload Identity Federation token:

- **Claude API:** Messages, Message Batches, Token counting, Models, Files, and Skills
- **Claude Managed Agents:** Agents, Sessions, Environments, Vaults, and Memory stores

The second group has a boundary to know. The allowlist checks requests sent to the Claude Managed Agents endpoints. It doesn't cover the agents themselves, and it doesn't apply to any networking in the Claude Managed Agents runtime.